**Q: Shared datasets live in `/data/shared`, and the worker runs in `/workspace`. How do I get `grep` and `glob` to search both? Go SDK, Claude Managed Agents, self-hosted.**

Add `/data/shared` to the `AllowedRoots` option of `AgentToolContext`, the object that holds the working directory and path policy for tool calls. `AllowedRoots` lists directories that the file tools can reach in addition to the working directory, so `/workspace` stays reachable. Python calls the option `allowed_roots`, and TypeScript calls it `allowedRoots`.

The setting covers all five file tools, so `read`, `write` and `edit` can reach `/data/shared` too, not only `grep` and `glob`. To have `write` and `edit` refuse paths there, list the directory in `ReadOnlyRoots` as well. Both options are guardrails for the file tools, not a sandbox, and neither affects `bash`. Managed Agents is in beta.